January 6 was the date Anthropic gave for a default change on Claude's Enterprise plans. Two conditions applied: the organization had to be eligible, and it had to have chosen no setting. For such organizations, Anthropic's general availability announcement said, the feature that would turn on by default was Claude Whiteboards, the shared board for team brainstorming with Claude.